With a spreadsheet of four Claude keys and the organization ID behind each one, a developer at a pottery-class booking site still has an empty column headed "ours or theirs?" Filling it takes one more value for a Claude Managed Agents (beta) sandbox: the **Organization ID** of the session's organization, which is the one that runs the session. The Claude Console shows it in Organization settings at platform.claude.com/settings/organization.

Compare each owner ID with that value. When they differ, another organization owns the key, and each call using it goes on the list to move out of the `limited` cloud sandbox. The exception is an owner on your trusted organizations list, whose credentials work in your sandboxes as your own do. That exception doesn't extend to Claude Code routine tokens: one from a trusted organization still counts as another organization's key.